Building and improving a website, increasing its traffic, and converting more of its visitors into customers are the goals that one Claude marketplace listing names for its plugin. That plugin is Ploy, an AI marketing platform that a person uses from within Claude. Getting started depends on connecting a Ploy account, which the listing gives as the first step.